# Worked example: one pull request, four interruptions

Dana has write access to a GitHub repository where Claude Code's PR Steward is on. She opens a pull request on a morning when PR Steward has just started on many pull requests across her organization.

**No start.** Her pull request doesn't have the `claude-pr-steward-watching` label. She comments `@claude steward`, and the label still doesn't appear. After a burst of starts like this one, the next step is to comment again later. She does, and the label arrives.

**A pause.** Partway through its work, PR Steward posts `PR Steward is paused on this pull request` and explains that usage credits ran out. The same opening words also cover unfinished billing setup, so Dana reads the rest of the comment to see which applies. An Owner of her Claude organization adds usage credits, although raising the spend limit was also an option. Her next push brings PR Steward back, and a comment would have done the same.

**A quiet stretch.** Dana moves to other work. No person comments or reviews, and only PR Steward pushes. Eventually it posts `Claude PR Steward stopped watching this pull request because for <N> days no person has commented or reviewed here`, with the number of days filled in. She adds the label again. Commenting `@claude steward` was the alternative.

**Declined requests.** The last comment reads `Claude PR Steward stopped watching this pull request because several of its requests to the model were declined`. PR Steward stopped to avoid sending more requests that were being declined. Dana could restart it if the comment says how, but a new session is billed as usual and can stop for the same reason. She finishes the remaining work herself.